"30+ years of tech-only specialization" is the track record claimed on one job-search listing in the Claude Marketplace. The same page states that its coverage reaches every tech discipline, from AI/ML to cybersecurity, and spans companies of every size. The job service described in these terms is Dice, whose listing gives Claude users access to its active tech jobs.